**Upstream test for Claude apps gateway**

The upstream of a Claude apps gateway is the model provider that this self-hosted service forwards Claude Code requests to. After a developer signs in to a new gateway, send a prompt from Claude Code to test that upstream. The step is needed because instance credentials for Amazon Bedrock and for Google Cloud's Agent Platform resolve on the first request, so a completed sign-in alone has not exercised them.